To limit an invited Claude Console user to creating Claude Code API keys and no other kind, the admin assigns the **Claude Code** role at invitation time. When the user should be able to create API keys of any kind, the right assignment is the **Developer** role. Each person invited to the Console organization for Claude Code access receives one of these two.